# Lab exercise: answering an incomplete tool call on the Claude API

**Setup.** An agent on `claude-opus-5-6` has one client tool, `get_weather`, which your application runs. Its `location` parameter is required. Suppose the response contains this JSON `assistant` message:

```json
{
  "role": "assistant",
  "content": [
    { "type": "text", "text": "I'll check the current weather for you." },
    {
      "type": "tool_use",
      "id": "toolu_01A09q90qw90lq917835lq9",
      "name": "get_weather",
      "input": { "unit": "celsius" }
    }
  ]
}
```

**Task 1.** Find the tool call and say what is wrong with it.

**Task 2.** State the usual cause.

**Task 3.** Give both available responses, and write the message for the one that continues the conversation.

**Solution 1.** The call is the `tool_use` block, which shares the assistant's content array with the generated `text` block. Its `input` has no `location`, so the call is invalid.

**Solution 2.** An invalid call usually means that Claude had too little information to use the tool correctly.

**Solution 3.** The first response is to expand the `description` values in the tool definitions and try the request again. It supplies the missing information, and it is the best approach during development. The second response keeps the conversation going with an error result that names the gap:

```json
{
  "role": "user",
  "content": [
    {
      "type": "tool_result",
      "tool_use_id": "toolu_01A09q90qw90lq917835lq9",
      "content": "Error: Missing required 'location' parameter",
      "is_error": true
    }
  ]
}
```

Given this result, Claude can call `get_weather` again with `location` filled in. Limit how many such retries your loop permits.